A finance operations developer wants to ship a spreadsheet template alongside the reporting instructions he gives Claude. A spreadsheet cannot be pasted into Terraform as text, and he would like to know what ends up in state.

The `anthropic_skill` resource of the Anthropic Terraform provider (public beta) manages a Claude skill, a directory of files with a `SKILL.md` at its root. Inside a `file` block, `content` holds UTF-8 text, while `source` names a file on disk to upload and is meant for binary or large files:

```terraform
file {
  path   = "my-skill/template.xlsx"
  source = "${path.module}/files/template.xlsx"
}
```

Terraform state stores only that file's SHA-256. He can read the hash from the resource's read-only `source_sha256` attribute, a map of strings that gives the lowercase-hex SHA-256 of each file whose content comes from `source`, keyed by the file's `path`.